After every shell command that Claude Code runs in his Git repository, Henrik opens a second terminal to see which files were touched. He also wants his automation script to receive that list.

The Boolean setting `bashEditDiffEnabled`, available in Claude Code v2.1.269 or later, chooses whether Claude Code records which files changed in a Git repository while a Bash command runs. When recording happens, the diff appears in the terminal after the command, and PostToolUse Bash hooks receive the changed-file list. Henrik adds it to his user settings, `~/.claude/settings.json`:

```json
{
  "bashEditDiffEnabled": true
}
```

His hook shouldn't assume the command caused every change. If another program or another Bash call modified a file while the command was running, that file can be listed too.